The agent view of the Zoom Cobrowse SDK is an iframe, according to the Zoom plugin's get-started guide. Its `src` is the agent URL with the session PIN in place of the `{PIN}` placeholder, and it carries an `allow` attribute listing camera and microphone.

```html
<iframe
  src="https://cobrowse.zoom.us/agent?pin={PIN}"
  allow="camera; microphone"
></iframe>
```

Setting up this view is the fourth step of the guide's integration.